**Generating an Ed25519 proof file on macOS or elsewhere**

On a Mac, Ed25519 key generation with the system `openssl` fails with `Algorithm Ed25519 not found`, because that binary is LibreSSL. Install OpenSSL 3 via `brew install openssl@3` and use `/opt/homebrew/opt/openssl@3/bin/openssl` (Apple Silicon) or `/usr/local/opt/openssl@3/bin/openssl` (Intel) in its place. With OpenSSL 3.0 or later available, generate the pair, base64-encode the last 32 bytes of the DER public key, and write the record that HTTP authentication to the official MCP Registry (preview) uses, `mcp-registry-auth`.

```bash
openssl genpkey -algorithm Ed25519 -out key.pem
PUBLIC_KEY="$(openssl pkey -in key.pem -pubout -outform DER | tail -c 32 | base64)"
echo "v=MCPv1; k=ed25519; p=${PUBLIC_KEY}" > mcp-registry-auth
```